Database tables must exist before the self-hosted Claude Managed Agents server can start under Docker Compose. A one-time container builds them, and the server starts only after that container has exited with status `0`. A developer who brings up the stack and never gets a running server should therefore inspect that container, which is named `migrate`:

```bash
docker compose logs migrate
```